**How a batch action is executed**

A batch action is a turn in which Claude sends several `tool_use` blocks from `computer_toolset_20260801`, the computer use toolset. The application runs them sequentially in the order given. As soon as one fails, it stops executing and answers every block still waiting with this exact text:

```
Not executed: an earlier computer action in this turn failed.
```

An agent loop being migrated from `computer_20251124` or `computer_20250124` may not be ready for batches. For that case, the tool parameters provide a way to limit Claude to a single action in each turn.